**Q: Our team uses a mix of fish, zsh and Windows machines. Which shells can Anthropic's `ant` CLI generate completions for, and can our onboarding guide give everyone the same command?**

`ant`, the command-line client for the Claude API, generates completion for four shells: `zsh`, `bash`, `fish` and `pwsh` (PowerShell). The command has the same form everywhere, and only the final word changes:

```sh
ant '@completion' zsh
ant '@completion' bash
ant '@completion' fish
ant '@completion' pwsh
```

Write the single quotes around `@completion` into your guide exactly as shown. Your Windows colleagues depend on them, because PowerShell interprets an unquoted `@completion` as a variable and drops it, so `ant` never receives that argument.